A non-root user named `agent`, UID 1000, is created by the Dockerfile in the riv2025-long-horizon-coding-agent-demo, the archived AWS re:Invent 2025 project. The reason, as its CLAUDE.md notes, is that running as root makes the Claude CLI reject `--dangerously-skip-permissions`. A process that needs `bypassPermissions` therefore has to run under an account other than root.